**When I hover over a slice of the doughnut chart from the build-dashboard skill, I only get the raw number, right? I'd have to add percentages myself?**

No, the percentage is already there. In the doughnut chart pattern of the build-dashboard skill (data plugin, Anthropic's anthropics/knowledge-work-plugins repository), the Chart.js tooltip `label` callback works out each segment's share of the total. It adds up the dataset, divides the hovered value by that sum, rounds to one decimal place, and returns the label, the formatted value and the share in parentheses:

```javascript
label: function(context) {
    const total = context.dataset.data.reduce((a, b) => a + b, 0);
    const pct = ((context.parsed / total) * 100).toFixed(1);
    return `${context.label}: ${formatValue(context.parsed, 'number')} (${pct}%)`;
}
```

`formatValue` is the skill's number-formatting helper, called here with the `'number'` format.